Canceling a message batch, deleting one and creating one are separately authorized on Claude Models on Google Cloud (Anthropic managed), and among the predefined IAM roles only `roles/claude.user` and `roles/claude.admin` can do any of them. A cancel request, `POST /v1/messages/batches/{message_batch_id}/cancel`, requires `messageBatches.cancel`. Removal with `DELETE /v1/messages/batches/{message_batch_id}` depends on `messageBatches.delete`, and submitting a new batch to `POST /v1/messages/batches` calls for `messageBatches.create`.